**Do I have to pass my AWS keys directly in code to authenticate when using Claude with AWS credentials?**

No, that is only one of two main methods. The evaluation set in the Claude Cookbook's Retrieval Augmented Generation guide (July 2, 2024) describes both ways to supply AWS credentials:

1. **Direct provision.** You supply the AWS access key and secret key yourself, and you can add an optional `aws_session_token`.
2. **Default AWS credential providers.** The credentials come from places such as the `~/.aws/credentials` file or environment variables.

If your keys already live in `~/.aws/credentials` or in environment variables, the second method means you don't need to pass them directly.